Turning an array into a message object takes a different class name once PHP code targets API version `2026-10-21` of the Claude API. Choose the class for the message's role, which fills in `role` without help, and call the method on that class. The old entry points, `MessageParam::fromArray()` and `(new MessageParam())->withContent()`, now end in the error "Call to undefined method".

```php
// Before
$message = MessageParam::fromArray($data);

// After, for an assistant message
$message = AssistantMessageParam::fromArray($data);
```